**Receiving Voyage embeddings as Base64**

Embeddings from Voyage AI's HTTP API arrive as lists of floating-point numbers unless the request asks otherwise. A caller who wants them compressed to Base64 encodings passes the value `"base64"` in the JSON request body. These were the only two formats supported at the time of the Claude Cookbooks embeddings guide from Anthropic. The optional argument that chooses between them, with a default of `None`, is `encoding_format`.